**Q: Our first hillclimb eval has no repetitions, no data splits and no confidence intervals yet. Do I pad `state.json` with empty placeholders?**

No padding is needed. Every field in a hillclimb `state.json` (schema v2) is optional unless it is marked required, and the renderer that builds `report.html` displays whatever it finds and hides whatever is missing. A state holding only `metrics`, `variants` and `examples` produces a working report.

The same renderer handles the other extreme. Once your eval grows to include reps (repeated runs), splits, judge explanations, attachments and confidence intervals (CIs), put them in the state and the report shows all of them too.